**Q: New to Claude Code here. I wrote a skill with a hook in its frontmatter, opened a session, ran `/hooks`, and the hook isn't listed. Did I break something?**

Possibly nothing is broken. A hook declared in a skill's frontmatter stays out of the `/hooks` list until the skill has been invoked in the current session, either by you or by Claude. Invoke the skill yourself, or ask Claude to use it, and then run `/hooks` a second time.

Should the hook still be absent after that, look for another cause. Two candidates are frontmatter that failed to parse and one of the limits that Claude Code places on skill hooks.